An always-on agent has to decide when to contact its user, and Anthropic says its research-preview agent judges this well and can tell what can wait. It sends a message once the work is finished or a decision from the user is required. The work itself happens on the agent's own cloud computer, through apps the user has connected. This agent is Claude Duet, which runs on Opus 5.5.